**How to run the batch upload in tres-wallets-upload**

These instructions cover Steps OC-6 and OC-7 of the on-chain flow in tres-wallets-upload, the skill in the TRES Finance plugin for Claude Code that adds wallets to Tres Finance. They describe what the skill directs Claude to do.

**1. Get final confirmation.** On receiving `TRES_WALLET_UPLOAD_CONFIRMED:`, parse its JSON payload and present a plain-text summary:

```
About to upload N wallets to Tres Finance:
- 3 ETHEREUM wallets
- 2 SOLANA wallets
- 1 TEZOS wallet (will update existing)

Shall I proceed?
```

Wait for an explicit "yes", "confirm" or "go ahead".

**2. Build one object per wallet.** `identifier` is the address and `parentPlatform` is the network. Leave out `platformKeys`, which is not included for on-chain wallets.

```json
{
  "name": "Treasury Hot",
  "identifier": "0xABCD...",
  "parentPlatform": "ETHEREUM",
  "tags": ["defi", "treasury"],
  "enforceCollectTransactions": true
}
```

**3. Call the mutation through the TRES MCP.**

```graphql
mutation UpdateBatchInternalAccounts($internalAccounts: [InternalAccountInput]) {
  updateBatchInternalAccounts(internalAccounts: $internalAccounts) {
    internalAccounts {
      id
      name
      identifier
      parentPlatform
      status
    }
    validationResults {
      iaIdentifier
      validationResult {
        issueType
        errorMessage
      }
    }
  }
}
```

**4. Chunk large batches.** If there are more than 100 wallets, divide them into groups of 50 and make the calls one after another.

**5. Report the outcome.** The response lists the accounts under `internalAccounts` and any problems under `validationResults`. Parse the latter and show the user every `issueType` and `errorMessage` it contains. State how many wallets succeeded and which failed. Where some failed, offer a retry limited to those wallets.